Kwame writes an internal library that measures prompt size for product teams spread over several clouds. He has one hard-coded constant for the model name and wonders whether it can stay a single string.

It cannot quite, because the model ID in requests to Claude's beta token-counting endpoint (`/v1/messages/count_tokens`) is spelled differently on one platform. Amazon Bedrock uses the ID with an `anthropic.` prefix:

```json
"model": "anthropic.claude-opus-5-5"
```

Claude Platform on AWS, Google Cloud (Anthropic managed) and Microsoft Foundry use the bare ID:

```json
"model": "claude-opus-5-5"
```

The easy mistake is to group the two AWS routes together. Claude Platform on AWS runs on an `api.aws` host like Bedrock does, yet its request carries the unprefixed name. Kwame keeps `claude-opus-5-5` as the base value and adds `anthropic.` only when the target among these four is Amazon Bedrock.